A chess-coaching site wraps every Claude call in a helper that returns only the reply text. When the owner asks how many tokens involved the prompt cache and how many went to the model's thinking, the developer begins estimating from the length of the strings.

The helper is discarding the real numbers. A response from the Claude API's Create a Message endpoint includes a `usage` object, and that object carries cache token counts and thinking token counts. The fix is to return and store `usage` alongside the text.

The exact field names are in the endpoint reference at `https://platform.claude.com/docs/en/api/messages/create.md`. That reference also defines the other response fields, the stop reasons and the streaming event types, so the developer can decide in one pass what else the helper should keep.